Does the padding that Claude adds to an image complicate the math of mapping points back? It doesn't, since the added area lies to the right of and below the picture and the top-left origin is untouched. One hazard remains: a coordinate returned by the Claude API can fall slightly outside the resized image, and scaling it as is would put it outside the original too. Limit x to the resized width and y to the resized height first (clamping), then apply a simple linear rescale on each axis.